**Q: I'm adding an agent, an output style, a workflow, and a theme to my Claude Code plugin. What should the folders be called, and can I tidy the agents into subfolders?**

Use these default directories under the plugin root, which apply when the manifest (`.claude-plugin/plugin.json`) doesn't point elsewhere:

- `agents/` for agent Markdown files
- `output-styles/` for output style Markdown files
- `workflows/` for workflow `.js` files
- `themes/` for theme JSON files

```text
deploy-tools/
├── agents/reviewer.md
├── output-styles/terse.md
├── workflows/release-audit.js
└── themes/dracula.json
```

Subfolders under `agents/` are more than tidying: they are part of the agent name, so choose them with the resulting name in mind.